**Q: Before I hit "run all" on the content moderation notebook in claude-cookbooks: how long will I be waiting, and what will it cost me?**

The README for Anthropic's content policy enforcement cookbook puts a default run of the notebook, `guide.ipynb`, at about 10 to 15 minutes, with a cost on the order of a dollar. Both figures are approximate and describe the default configuration, in which the evaluation cell processes just 2 samples per domain. Setting `RUN_FULL_EVAL=1` produces the full table instead, and that isn't the run the estimate describes. If you only want to see results, the notebook ships fully executed, so its outputs can be read without running anything.